**Q: I'm the new tenant admin for our Claude for government deployment. We bought seats, but where do I actually hand them out to our organizations?**

Go to the **Seats** page in the tenant admin portal. In Claude for government, purchased seats sit in a pool that belongs to a billing account, and a billing account funds one or more organizations. On the **Seats** page, a tenant administrator splits each account's pool among the organizations it pays for. You are distributing seats to organizations there, not to individual people. Once an organization has its share, its owners decide which users get which seat tier.